A customer success director reads that Anthropic uses an AI agent to help prospects buy, and asks whether the company sees it as a one-off fix for a crowded contact form or as the start of something wider.

Carl Johnson, a sales development leader at Anthropic, answered this in his September 30, 2026 article. He wrote: "The buying agent is our first step toward agents across the whole customer relationship." The buying agent, built on Claude Managed Agents (beta), takes a prospect from wanting Claude for their company to a completed purchase.

Johnson also pointed to one feature that could support more use cases. At the time of writing, customers discovered the agent on Anthropic's website. Managed Agents supports scheduled runs, which he said gives the team a path to explore other types of customer engagement.